**Annotated prompt layout: a study tool for research papers on the Claude Messages API**

Students upload a paper and question it. Prompt caching fits this kind of tool: whole books, papers, documentation and podcast transcripts can be embedded in the prompt for users to ask about, and complete long-form material, images included, goes in without increasing response latency. Coding assistants work the same way, keeping relevant sections or a summary of a code base in the prompt for auto-complete and Q&A.

Each request is ordered like this:

1. The system instructions for the tutor.
2. The full paper with its figures, whose last block carries `"cache_control": {"type": "ephemeral"}`.
3. The current time and the student's question.

*Note on items 1 and 2.* These are stable and reusable, the qualities that make content worth caching. Background information, other large contexts and frequently used tool definitions qualify too. Such content belongs at the beginning of the prompt.

*Note on the marker.* The block carrying `cache_control` is the cache breakpoint, the end of the cached prefix. It sits on the last block that is the same in every request, which here is the end of the paper.

*Note on item 3.* Moving the marker down to the question would defeat the cache. Claude writes an entry only at the breakpoint, so a block that changes per request yields a prefix hash that never matches. The lookback, which searches earlier positions for a cache entry, cannot rescue the paper either, because it finds only entries that previous requests wrote at their own breakpoints.

*Note on short papers.* A one-page abstract may be too small. The cached portion has to reach the minimum token count for the model and platform in use.